Marisol reorganizes the notes her travel agency keeps in a memory store and wants to move a document from one folder-like path to another. Her worry is that other tooling points at that document and will lose track of it after the move.

In the Anthropic Terraform provider, which is in public beta, each such document is an `anthropic_beta_bedrock_memory` resource: a text document at a path inside a memory store. The path tells you where the document sits, but it is not how you address it. Every memory has a unique ID that looks like `mem_...`, exposed as the read-only `id` attribute, and that ID stays the same when the path changes. To retrieve, update or delete the memory, Marisol's tooling passes this ID, so references built on `id` keep working after she changes the path.